**Q: One-sentence prompt, Claude Code plugin. Can I make it a slash command without creating a whole Markdown file?**

Yes. Define it inline in the plugin's manifest, `.claude-plugin/plugin.json`, using the object form of the `commands` key. The command name is the key, and `content` carries the prompt text:

```json
{
  "name": "my-plugin",
  "commands": {
    "about": {
      "content": "Summarize what this repository does in three sentences.",
      "description": "Summarize the repository"
    }
  }
}
```

This creates `/my-plugin:about`. To confirm that it loaded, load the plugin and run `/my-plugin:about` in the session. Keep in mind that with the `commands` key set, Claude Code uses it in place of scanning the `commands/` folder.